**Q: What goes in `test-runs.json` for modernize-verify? Do I put pass counts there?**

No counts: paths and words only. In step 5 of the Code Modernization plugin's `modernize-verify` command, Claude writes `analysis/$system/equivalence/test-runs.json` once (`$system` is the system's name). It holds `date`, `legacy` (`ran`, `how`, `why`), `leftOut`, `suites` and `canaries`. A canary is a test run against a scratch copy with one line deliberately broken:

```json
"canaries": [ { "module": "<module>", "change": "<what you broke>",
               "junit": ["analysis/$system/equivalence/canary/<module>"], "log": [] } ]
```

Every suite and canary needs a `junit` or `log` path, because a file the proof pack script cannot parse is no evidence. `module` is the folder name under `modernized/$system/`, though an uplift's suites and canaries may name a unit. A `note` puts the cause first, in under 250 characters.